**Quick check: Anthropic built the Legal Brain Agent plugin itself, right?**

No. Although Legal Brain Agent (「LegalBrain エージェント」) appears on the Claude marketplace, its MCP server was developed by Bengo4.com. The plugin's listing calls Bengo4.com "Japan's leading legal platform," which is the listing's own wording for the company. What Bengo4.com built is a server that gives Claude access to a Japanese legal database and a legal-specialized AI agent, intended for lawyers and corporate legal professionals who want to run legal research from inside Claude.